**Opting a gateway policy in for desktop app users**

Developers who already reach their models from the Claude Code CLI through a Claude apps gateway don't get Claude Desktop support automatically. Two gateway-side conditions have to hold first. The machine running the gateway server needs Claude Code v2.1.203 or later, since the gateway ships inside the `claude` binary. And the policy covering the user has to be opted in, which an administrator does with the `desktop` key.